**Step 5 of `/legal-response`: Generate Response**

Generate Response is the fifth step of the `/legal-response` skill in Anthropic's Legal Productivity Plugin. It tells Claude to populate the template with the details gathered from the user and to present the draft to the user for review before sending. The response should use an appropriate tone (professional, clear, not overly legalistic for business audiences), include all required legal elements for the response type, reference specific dates, deadlines and obligations, provide clear next steps for the recipient, and include appropriate disclaimers or caveats.